**Q: Mid-chat, Claude told me it couldn't respond "due to unexpected capacity constraints." Is that something about my account or how much I've been using it?**

It reflects demand across the whole system. Capacity issues happen when Claude's infrastructure is under high demand system-wide, and while chatting you may see: "Due to unexpected capacity constraints, Claude is unable to respond to your message. Please try again soon." That is separate from your plan's usage limit, which has its own messages, such as "Approaching 5-hour limit." Capacity constraints are temporary, so send your message again in a few minutes.